Marking a business rule wrong or in need of discussion has consequences for the rest of a project in Claude Code's code-modernization plugin, because such a rule is unsettled. It shows up as an open question, and no Behavior Contract is ever built on it; that is how `brief` treats it. A wrong rule is not pinned as the oracle, the reference for expected behavior, and a P0 rule still being discussed brings the work to a stop; those two safeguards apply in `transform` and `reimagine`. The verdicts come from `modernize-review`.